**`Timeout`, `Limits` and transports: which library they come from**

`Timeout`, `Limits`, `HTTPTransport(...)`, `AsyncHTTPTransport` and `MockTransport` exist in both `httpx` and its fork `httpx2`. Whenever one of them is handed to the `anthropic` Python SDK 1.x, the `httpx2` version is the required one. Code that still builds them from `httpx` is among the breaking points of the upgrade from 0.x and has to be edited.

```python
import httpx2
from anthropic import Anthropic, DefaultHttpxClient

client = Anthropic(
    timeout=httpx2.Timeout(60.0, connect=5.0),
    http_client=DefaultHttpxClient(transport=httpx2.HTTPTransport(retries=1)),
)
```